Getting an API key at sign-in means choosing "Anthropic Console (API key)" in Claude Code 2.1.353, because the plain "Anthropic Console" sign-in stopped creating a key on most setups. Opening a particular plugin's install step is done with `/plugin install <plugin>@<marketplace>` or `/plugin install <plugin> --marketplace <source>`, both added in that version. These changes belong to the Claude Code extension for VS Code.